Part 2 of the cold-start interview in the commercial-legal plugin, from Anthropic's claude-for-legal repository, builds the team's playbook: its negotiating positions and fallbacks. It takes about 3-4 minutes and is optional. With a playbook, the review skills (vendor-agreement-review, NDA triage and SaaS MSA review) work from the team's own positions instead of generic ones. When a user skips it, those skills use defaults and tell the user whenever they hit a position that hasn't been set.